# Design note: one Entra app registration, two kinds of sign-in

An organization can run Claude Desktop on 3P through the OS identity broker (the operating system's Microsoft sign-in component) while Claude Code in the terminal signs in through the browser. The second path exists for organizations that manage Claude Code from the Enterprise Admin Console, use the sign-in flow `broker`, and turn on **Allow Claude Code to sign in with the browser instead of the Entra broker**. Each path needs its own entries in Microsoft Entra ID.

**Public client flows for the broker.** Requests made through the broker include no client secret. The registration must therefore have **Allow public client flows** set to **Yes** under **Authentication**. A value of No produces error `AADSTS7000218` at sign-in, and changing it to **Yes** resolves the error.

**Broker redirect URIs.** Every platform you deploy to has a broker redirect URI, registered under **Authentication → Mobile and desktop applications**. Errors `AADSTS50011` and `AADSTS900971` indicate that the platform's URI is missing or isn't an exact match for the required value. The remedy is to add it or correct it in that same place.

**A callback for Claude Code.** Browser sign-in from Claude Code requires a separate redirect URI, `http://127.0.0.1/gateway-sign-in/callback`. It goes under **Mobile and desktop applications** in the registration whose client ID is shown on the **Connection** page. Two variations apply:

- When **Redirect host** is `localhost`, the `localhost` form of the address is the one to add.
- When the portal refuses the address, it goes into the app manifest as a redirect URI for a public client (mobile and desktop).